**A cleanup script that can see a rule but can't remove it**

At an insurance quoting startup, a nightly job removes outdated rules about which hosts Claude can contact. One rule appears in every listing, yet deleting it returns `400`.

The job uses the Claude Tag API (beta, Claude Enterprise organizations only), where these rules are domain entries in a Bundle. Each entry in a response has a Boolean `read_only` field. When it is `true`, the API can read the entry, but both an update and a delete return `400` with the error code `domain_read_only`. An entry is read-only when it has a setting that this API can't set.

The job should check the flag before calling `POST /domains/{domain_id}` or `DELETE /domains/{domain_id}`. In plain Python, where `entries` is a list of entries parsed into dictionaries:

```python
editable = [e for e in entries if not e["read_only"]]
```